Four tool names, `list_sources`, `get_source`, `get_source_tools` and `call_source_tool`, make up the complete tool list on one Claude marketplace page. They belong to a connector that gives Claude access to government data which USAFacts organizes and maintains, drawn from dozens of federal sources according to its listing. The connector that provides these four tools is the USAFacts Government Data Connector.